**`CLAUDE_CODE_USE_ANTHROPIC_AWS` and `ANTHROPIC_AWS_WORKSPACE_ID`**

`CLAUDE_CODE_USE_ANTHROPIC_AWS=1` is the environment variable setting for using the Claude Agent SDK with Claude Platform on AWS. It isn't sufficient alone: `ANTHROPIC_AWS_WORKSPACE_ID` must be set as well, and AWS credentials must then be configured. On macOS or Linux, with a placeholder for the ID:

```bash
export CLAUDE_CODE_USE_ANTHROPIC_AWS=1
export ANTHROPIC_AWS_WORKSPACE_ID=your-workspace-id
```